A gateway that redirects model requests from `http` to `https`, or to a different host or port, started causing an error in Claude Desktop with v20.24353.0 on 2027-01-05. The change applied to third-party (3P) deployments. The remedy, to be applied ahead of the update, is to enter the address where the redirect ends as the provider's base URL, for instance in `inferenceGatewayBaseUrl`.